Keys with no organization of their own follow two special rules in the Plugins API for Claude Enterprise. First, they must always pass `organization_id`, the query parameter that names the organization to read. Second, they receive `404` on every request while the Compliance API is off. That status differs from the `400` returned in the same situation to other keys that hold `read:compliance_org_data` without `read:plugins` or `read:org_audit`.